**Which Kajabi Connector Tool Fits the Task? A Decision Guide**

The Claude marketplace listing for the Kajabi connector says Claude can build courses and coaching products, draft email broadcasts and sequences, publish blog posts and landing pages, manage offers, search contacts and products, and update a site's theme content. The connector's tools are the named actions available to Claude. This guide matches email, site and organizing tasks to those names.

**Is the task about email or a newsletter?**
- A broadcast: `create_broadcast`.
- A sequence: `create_sequence`, with `add_sequence_email` for an email in it.
- A newsletter: `create_newsletter`, and `create_newsletter_post` for a post.

**Does it concern the site or its content?**
- Blogging: `create_blog` and `create_blog_post`.
- A landing page or a form: `create_landing_page` or `create_form`.
- Navigation: `create_navbar` and `create_navbar_link`.
- A post, an announcement or media: `create_post`, `create_announcement` or `add_media`.

**Is it something else?**
- A segment or a tag: `create_segment` or `create_tag`.
- An automation: `create_automation`.
- An event: `create_event`.
- An account user: `add_account_user`.

Similar names are easy to confuse. Three different tools end in "post": `create_post`, `create_blog_post` and `create_newsletter_post`. Three of the tools above start with `add_` and not `create_`, namely `add_sequence_email`, `add_media` and `add_account_user`.